**Q: After Remote Control connected, Claude Code in VS Code told me "The usage fix wasn't fully sent. Open usage and try again." How do I get past it?**

Disconnect Remote Control first, then try again. That is the fix when the Claude Code VS Code extension shows this message after Remote Control connected:

```text
The usage fix wasn't fully sent. Open usage and try again.
```

The message's own wording only tells you to open usage and retry, so the disconnect step is easy to miss. Put it ahead of the retry. This fix is for the situation you describe, where the message appeared after Remote Control had connected.